Mireille maintains the build tooling at a logistics firm. Last month's release of an internal add-on for Claude worked, this month's doesn't, and she wants the exact files of the older release to compare them side by side.

The organization Plugins API has an endpoint for this, Download Plugin Version Archive:

```
GET /v1/organizations/plugins/{plugin_id}/versions/{version}/content
```

It returns one version's `.zip` archive exactly as stored, so what she unpacks is the stored version itself. She puts the Plugin's ID in `{plugin_id}` and the version in `{version}`. `GET /v1/organizations/plugins/{plugin_id}/versions` lists the versions, newest first, if she needs to find the older one.

One condition matters when the Plugin sits in a member's personal plugin marketplace: such downloads can be recorded on the Compliance API activity feed.